**A retry loop that never succeeds**

Kenji's overnight test-generation script calls his company's Claude apps gateway and started receiving `429` responses. He wrapped the call in a retry loop, and it spun until morning.

He had passed a gateway spend limit. When a developer is over any cap, their `/v1/messages` requests fail with:

- status `429`
- error type `billing_error`
- header `x-should-retry: false`
- a `retry-after` header giving the seconds until the cap's period ends (absent on gateway servers before v2.1.225)

Immediate retries don't clear this. The block lasts until an admin raises the cap or, for a cap above $0, until it resets. A `"0"` cap is not lifted by a reset. Kenji's script should stop when it sees `x-should-retry: false`, then either wait out the period or have him ask an admin for an increase.